**Using a skill that lives in another repository**

To give a Claude API agent a skill kept on GitHub, such as one from Anthropic's open-source collection at `https://github.com/anthropics/skills`, reference the skill's directory by URL: `https://github.com/<owner>/<repo>/tree/<branch>/<dir>`. The `ant` CLI's `ant apply` command (version 1.30.0 or later) handles both the download and the upload. New commits on the branch aren't picked up automatically, since the skill is held at the commit that was resolved; the flag that releases this pin is `--upgrade`. Access to a private repository comes from setting `GITHUB_TOKEN`.